# How to set up computer use and screenshot size on Claude Sonnet 5

Computer use lets Claude operate a computer while working from images of the screen. These steps cover the identifiers and image sizes that apply to Claude Sonnet 5.

**1. Pick the tool.** Claude Sonnet 5 supports computer use through two identifiers, and it supports a separate browser use tool for tasks inside webpages.

| Purpose | Identifier |
|---|---|
| Computer use toolset | `computer_toolset_20260801` |
| Computer use tool version | `computer_20251124` |
| Browser use tool, for tasks inside webpages | `browser_toolset_20260801` |

**2. Stay within the ceiling.** Computer use on Claude Sonnet 5 works across resolutions. The maximum is 2576px / 3.75MP.

**3. Start at 1080p.** In Anthropic's internal computer use testing, sending images at 1080p balanced performance and cost well. That makes it a sensible first setting, even though the model accepts larger images.

**4. Step down if cost is the main concern.** For particularly cost-sensitive workloads, 720p and 1366×768 cost less and still perform strongly.

**5. Test on your own tasks.** The ideal settings depend on the use case, so run your real workflows at each candidate size and compare results and spend.

**6. Vary effort too.** The effort parameter trades Claude's intelligence against token spend and defaults to `high` on Claude Sonnet 5. Trying other effort settings is another way to tune how the model behaves in computer use, alongside the image size.